**Decision guide: choosing a lookup tool in the Adobe Workfront plugin for Claude**

Adobe Workfront appears in the Claude marketplace under the tagline "Manage planning, projects, tasks, and approvals". The plugin lets users search, summarize, create and update projects, tasks, workspaces, planning records and approvals without leaving Claude. Ten of its listed tools concern users, teams, projects, region and documents, and their names indicate what each one looks for and, in several cases, what it starts from. The matches below follow the names.

**When the target is a person or a team**

- For the current user, the tool is `approvals_get_current_user`.
- For a user known by name, the tool is `approvals_find_user_by_name`.
- For a team known by name, the tool is `approvals_find_team_by_name`.

**When the target is a project**

- Starting from the project's name points to `approvals_find_project_by_name`.
- Starting from an owner points to `approvals_get_projects_by_owner`.

**When the target is a document**

- A name leads to `approvals_find_document_version_by_name`, which looks for a document version.
- A version ID leads to `approvals_get_document_by_version_id`.
- A project leads to `approvals_get_documents_by_project`.
- Document scope is the subject of `approvals_resolve_document_scope`.

**When the target is the region**

- The Adobe region has its own tool, `approvals_get_adobe_region`.

A pattern helps with recall. Among these ten tools, all four names that use "find" end in `_by_name`, while none of the names that use "get" does. All ten carry the `approvals_` prefix, including those about users, teams, projects and region.